**More reasoning, same missing answer**

A property management startup built a tenant help bot on the Claude API. Tenants ask which day the recycling truck visits their building, and the bot has never been given those schedules. The developer hopes that having Claude reason longer will produce the right day.

It will not. Thinking, the work that Claude does before it answers, adds no facts that Claude lacks. For that reason it does not make every answer better. Its strength is in answers that depend on steps, such as math, coding, analysis, and agent work, whereas a lookup like this one gains little.

The bot's problem is missing information, so the developer needs to give Claude the building schedules. Thinking would be more useful for a stepwise question, such as working out prorated rent from dates and amounts the bot already has.